**How to add, check and remove a Claude Code API key on Windows**

Claude Code picks up an API key from the environment variable `ANTHROPIC_API_KEY`. A key stored there takes precedence over a subscription login and is billed at API pay-as-you-go rates. The steps below cover the two Windows shells, CMD and PowerShell, and the system settings.

**Add the key permanently**

1. Open System Properties → Advanced → Environment Variables.
2. Click "New" under "User variables".
3. Type `ANTHROPIC_API_KEY` as the variable name.
4. Enter your API key as the variable value.
5. Click OK, then restart your terminal.

**Check the value**

Use a terminal outside Claude Code. The syntax depends on the shell.

CMD:
```
echo %ANTHROPIC_API_KEY%
```
PowerShell:
```
echo $env:ANTHROPIC_API_KEY
```

**Clear it from the terminal you are in**

In CMD, assign the variable an empty value, with nothing after the equals sign:
```
set ANTHROPIC_API_KEY=
```
PowerShell uses a removal command instead:
```
Remove-Item Env:ANTHROPIC_API_KEY
```

**Remove it permanently**

Permanent removal is a separate step from those two shell commands. To stop Claude Code from picking the key up for good, delete `ANTHROPIC_API_KEY` from the System Environment Variables settings. Restart the terminal after this change as well, and repeat the `echo` check for your shell to see whether the key is gone.